Once a day, Anthropic checks a bucket that an organization uses as customer-owned storage, and both a failure and a later return to passing can trigger a notification. A failed check leads to the event `external_storage.failed`. A bucket that passes again after failing leads to `external_storage.recovered`. A handler could open an alert on the first and close it on the second. Both event types were added on November 23, 2026 to organization webhooks on Claude Platform, which were in beta.